"Claude Code, Level 1: From Ticket to Pull Request" is a virtual workshop run by Anthropic. It is free, lasts 90 minutes and is offered on multiple dates. During the session, attendees use Claude Code to carry one ticket all the way to a reviewed pull request. Anthropic sums up the format in a single line: "Take a ticket to a reviewed pull request in 90 minutes."